Halfway through a port, a developer at an online bookstore notices her agents holding back and translating less than she asked for.

Anthropic's July 16, 2026 article on code migrations with Claude Code, drawn from projects that used Claude Fable 5, Claude Opus 4.8 and dynamic workflows, says agents in step 3 (translate everything) can be overly cautious with how much work they do. The fix can be a blunt, emphatic prompt instruction, with the context that the compiler will catch mistakes in the next step.

Uncertain spots still get recorded. Anything the translator can't execute confidently is flagged with this comment, to be dealt with in step 4, the compile step:

```
// TODO(port): <reason>
```